# Troubleshooting: attaching to a Claude Code background session

A background session in Claude Code is a full conversation that keeps running without a terminal. You enter it with `claude attach <id>` or by opening its row in agent view, the research-preview screen started with `claude agents`. Several releases changed what happens when the session isn't ready.

**`claude attach` fails with `job not found` or `still starting`.** Before v2.1.210, these errors could appear while the background service was starting or reconnecting. In v2.1.210 the command was changed to wait through that period. The release also made it report a session that finished during the attach as exited, and apply a terminal resize made during a slow attach once the attach completed.

**The command pauses and prints a status line.** The session may be restarting. Version 2.1.205 made `claude attach` wait up to about 60 seconds for a restarting session, with a status line naming why, where earlier versions failed.

**Earlier conversation text appears before the session is ready.** When the session's process has stopped, it has to start again. Version 2.1.208 began filling that gap with the last screenful of the transcript. Older versions displayed only a `Session is starting` note.

**Agent view refuses to open a stopped session.** Check whether the same conversation is already open in another session that is running. Version 2.1.203 started refusing that case with a message; previously the attempt failed the row.

If you meet one of the older behaviors, compare your Claude Code version with the release named in that entry.